Suppose a company builds a product on Azure, and its customers reach Claude through that product. Entering the Azure subscription in the Verification Portal, Anthropic's site for linking cloud accounts, is the wrong move for this company. The job belongs to its Anthropic account team, who link the Foundry organization instead. This rule covers customer-serving products that run on Claude in Microsoft Foundry.